Setting up a Claude Agent SDK program that defines subagents follows a common pattern in Anthropic's examples. The allowed tools include the one that Claude uses to delegate: `allowed_tools=["Read", "Grep", "Glob", "Agent"]` in Python, with the same list under `allowedTools` in TypeScript. The imports differ by language. A TypeScript file begins with `import { query, type AgentDefinition } from "@anthropic-ai/claude-agent-sdk";`, and a Python file uses `from claude_agent_sdk import query, ClaudeAgentOptions, AgentDefinition`.